`stop_reason` has two expected values in the traditional tool calling loop of the Claude Cookbook's programmatic tool calling tutorial: `end_turn` and `tool_use`. The Python code treats anything else in a Claude API response as unexpected. It prints the reason, leaves the loop, and returns the first text block, or a fallback string when the response contains none.

```python
else:
    print(f"\nUnexpected stop reason: {response.stop_reason}")
    final_response = next(
        (
            block.text
            for block in response.content
            if isinstance(block, (BetaTextBlock, TextBlock))
        ),
        f"Stopped with reason: {response.stop_reason}",
    )
```